**Q: What goes in `subject_prefix` for an Okta service app? It's called a prefix, so should it end in `*`?**

Use the service app's complete Client ID and add no trailing `*`. A Workload Identity Federation rule for the Claude API uses its `match` block to select which Okta tokens it accepts. For a service app on the `client_credentials` grant, Okta sets the token's `sub` claim to the Client ID, so the full value pins the rule to exactly that app:

```json
{
  "match": {
    "subject_prefix": "0oa1b2c3d4e5f6g7h8i9",
    "audience": "https://api.anthropic.com"
  }
}
```

Replace the example ID with the Client ID Okta generated when you created the API Services app integration. The goal is the narrowest match that fits, because other service apps on the same authorization server share your issuer.